**Test plan: a retry function for refused Claude batch requests (Python SDK)**

A team runs its first Message Batch on `claude-sonnet-5-6`, one of the Opus, Sonnet and Haiku models that Anthropic lists for the refused-batch retry pattern. The others are `claude-sonnet-5-5`, `claude-haiku-5-5`, `claude-opus-5`, `claude-opus-5-5` and `claude-opus-5-6`. The team's retry step follows Anthropic's Python example. Here `refused_ids` holds the `custom_id` values of requests that a safety classifier declined.

```python
retries: list[Request] = []
for custom_id in refused_ids:
    retries.append(
        {
            "custom_id": custom_id,
            "params": {
                "model": "claude-opus-4-8",
                "max_tokens": 1024,
                "messages": [{"role": "user", "content": prompts[custom_id]}],
            },
        }
    )

if retries:
    batch = client.messages.batches.create(requests=retries)
    print(batch.id)
```

**Case 1: no refusals.** With `refused_ids` empty, assert that `client.messages.batches.create` is never called.

**Case 2: two refusals.** Assert that `retries` has two items and that each keeps the `custom_id` it had in the first batch.

**Case 3: request shape.** Each item's `params` should contain `model`, `max_tokens` and `messages`. With the example's values, these are `claude-opus-4-8`, 1024 and a single user message.

**Case 4: prompt lookup.** Batch results don't include the original request, so the content must come from the team's own `prompts` mapping. Assert that the text matches the prompt stored under that ID.

**Case 5: configuration and output.** Like Anthropic's example, the script takes the ended batch's ID from the `MESSAGE_BATCH_ID` environment variable and prints the `id` of the new batch. Assert both.